**Two services, both silent. The Python one emits no Anthropic SDK spans, and neither does the Java one. Same cause?**

Possibly, so start with the checks that apply to both:

1. Register the OpenTelemetry tracer provider, the object that creates spans and passes them to your exporter, before the first Claude call.
2. Confirm the Anthropic SDK is installed or upgraded to the latest version, with the OpenTelemetry SDK present. In Python that means `pip install --upgrade anthropic` and `pip install opentelemetry-sdk`.
3. Make sure the environment variable `ANTHROPIC_OPEN_TELEMETRY` isn't `false`.

Java has an extra suspect. When another dependency sets `opentelemetry-api` below 1.57.0, the Java SDK doesn't deliver spans to your registered tracer provider, or doesn't send trace context to the API. Upgrade `opentelemetry-api` to 1.57.0 or later.